A consultant named Tomasz sets up recurring agent jobs for three clients. One calls Anthropic directly, one works through AWS, and one works through Google Cloud. While writing a shared request helper, he wonders whether each client needs a different flag to opt in to the beta.

One value covers all three. Creating a Claude Managed Agents deployment, which is a saved combination of agent, environment and starting events, is a beta operation on `POST /v1/deployments`. The curl request carries this header:

```bash
-H 'anthropic-beta: managed-agents-2026-04-01'
```

That exact line appears in the request for the direct Claude API, in the one for Claude Platform on AWS, and in the one for Google Cloud (Anthropic managed). Tomasz can therefore store `managed-agents-2026-04-01` as one constant in his helper. It is separate from `anthropic-version: 2026-10-21`, which the three requests send alongside it.